For the `pause_turn` stop reason, the beta tool runner in Claude's TypeScript SDK resumes the turn by itself, starting with `@anthropic-ai/sdk` 0.121.0. A guard that throws on cut-off tool input therefore lets `pause_turn` through alongside `tool_use`, even when the message contains a `tool_use` block. `TruncatedToolInput` below is an application-defined error.

```typescript
class TruncatedToolInput extends Error {}

const hasToolUse = message.content.some((b) => b.type === "tool_use");
if (hasToolUse && message.stop_reason !== "tool_use" && message.stop_reason !== "pause_turn") {
  throw new TruncatedToolInput(`tool input cut off by ${message.stop_reason}`);
}
```